`managed-agents-2026-04-01` covers nearly the whole feature set of Claude Managed Agents (beta). Its list has eleven entries: Agents, Environments, Sessions, Events, Session Resources, Session Threads, Outcomes, Multiagent, Vaults, Credentials and Deployments. Memory Stores is absent from the list. That feature is enabled by `agent-memory-2026-07-22`, which replaces the general header on memory store endpoints.